**Q: I maintain the error-handling switch in our Go service. What new errors came with SDK 2.20.0?**

A: Version 2.20.0 of the Anthropic Go SDK (anthropic-sdk-go, 2026-12-09) added these named errors:

- `inference_geo_required`, for messages
- `baa_confirmation_required`, for workspace create and update
- `compliance_api_in_use`, for compliance settings updates
- `linked_billing_required`
- `media_download_failed`
- `media_processing_failed`

Two further groups were added in the same release. One was a set of error codes for JSON value limits and document text limits. The other was a set of session error types for images and documents that an agent went on without.